Claude Tag is the feature a contractor has been asked to bring under Terraform for a design agency. She wonders whether she must add a special request header by hand before she can read a Slack channel's setup.

For the Claude Tag value, she does not. The `anthropic_beta_claude_tag_slack_channel` data source in the Anthropic Terraform provider (public beta) always sends `experimental-claude-tag-2026-10-21` in the `anthropic-beta` header. The optional `betas` argument, a list of strings, exists for further values. Whatever she lists there is sent in addition to that fixed value and in addition to the `betas` set on the provider itself.

```hcl
data "anthropic_beta_claude_tag_slack_channel" "studio" {
  id    = var.channel_id
  betas = var.extra_betas
}
```

If she leaves `betas` out, the header still carries `experimental-claude-tag-2026-10-21` together with the provider's own values.